**I left `version` out of my `predefined_agents` entries on purpose, so they float to the latest release. Correct?**

Omitting `version` doesn't make a reference float. Claude Managed Agents (beta) takes a snapshot of an agent's configuration when that agent is created or updated. An entry such as this one is pinned to the referenced agent's latest version when the listing agent is created, or when an update sends the list:

```python
{"type": "agent", "id": reviewer_agent.id}
```

Edits that you make to the reviewer's definition afterward aren't picked up. An update to the listing agent that doesn't send the list leaves the existing pins as they were. The same pinning applies under both settings, `subagents.predefined_agents` and `workflows.predefined_agents`.